AI Fluency for Scientists (beta) is a Claude Academy course aimed at working scientists in the life sciences. It names three kinds of scientist as its audience: bench, computational and clinical. No AI experience is required to take it, so a researcher who is new to AI tools can begin with the first lesson.